A remarkable capacity for reasoning shown consistently, well-balanced answers, and a tone that users liked were the qualities one Perplexity employee attributed to Claude, when the answer engine was running Claude 3 Haiku, Claude 3 Opus and Claude 3.5 Sonnet. The assessment appeared in Anthropic's customer story about Perplexity and came from the company's infrastructure engineer Aarash Heydari.